**Three conditions that call for extra Claude cache breakpoints**

Additional cache breakpoints, meaning more than one `cache_control` marker in a Claude Messages API prompt, are needed in only three cases. The first is a growing conversation that pushes the breakpoint 20 or more blocks past the last cache write, leaving the earlier entry outside the lookback window. The second is content updating at different frequencies. The third is wanting explicit control over what gets cached to optimize cost. This Python `system` value illustrates the second case:

```python
system = [
    {
        "type": "text",
        "text": "<instructions that rarely change>",
        "cache_control": {"type": "ephemeral"},
    },
    {
        "type": "text",
        "text": "<RAG documents refreshed daily>",
        "cache_control": {"type": "ephemeral"},
    },
]
```